A reply that stops partway, or has no answer at all, can result from Claude reasoning so long that the request's token limit ran out. In the Claude Messages API, thinking and the answer draw on one shared limit. Either give the request more room or reduce effort so that Claude thinks less deeply. The limit to raise is `max_tokens`, which Go and C# code spells `MaxTokens`, Java code `.maxTokens()`, and PHP code `maxTokens`.